The Lawstronaut MCP is the Model Context Protocol server that the Lawstronaut plugin connects to Claude. According to its Claude marketplace listing, the server gives access to legislation, regulations, case law, regulatory guidance, enforcement actions and legislative history, with "and more" added after that list. The listing says this material spans 170+ jurisdictions.